Capitalization and the underscore vary by language in the field that sets async tools on a Claude Managed Agents session, a beta feature with the header `managed-agents-2026-04-01`. A PHP or Java developer writes it with a lowercase first letter, as `asyncTools`. A Go or C# developer capitalizes both words, as `AsyncTools`. In every other case, the field is `async_tools`.